Kenji, a sales analyst, asks Claude for help in two places in Slack: the team channel and a private chat. He notices that the two seem to reach different tools, and he wants to know on whose behalf each piece of work is done.

In Claude Tag, the Slack integration available in beta on Team and Enterprise plans, the place decides it. Work done in a channel is attributed to the organization's Claude identity, and Claude uses the tools and access that an admin set up for that channel. Work done in a direct message runs on Kenji's own Claude account, with the capabilities he has enabled there, such as web search and his connected tools.

For a team report that should come from the organization's Claude identity, he tags @Claude in the channel. For a task that depends on his personally connected tools, he sends a direct message.